During a software purchase, a product lead points to the agreement's $100K liability limit and asks counsel whether that number really bounds what could be owed in a dispute.

It may bound very little. Carveouts are the claims that a contract places above the cap, and the vendor-agreement-review skill in Anthropic's claude-for-legal repository (commercial-legal plugin) explains their effect: a $100K cap with uncapped indemnity for data breach, IP and confidentiality is functionally uncapped for the claims that actually arise in SaaS disputes.

The skill tells Claude to enumerate what sits above the cap, enumerate what sits below it and is actually capped, and then assess whether the capped surface matters. Its model wording is: "The cap covers [general contract breach]. Data breach, IP indemnity, and confidentiality are carved out and uncapped. For this vendor's risk profile, the capped surface is [meaningful / nominal]."